**One accumulator for both streaming modes**

Code that already joins streamed tool input fragments from the Claude Messages API and parses them when the block closes follows the right steps for both buffered and unbuffered tools. The difference lies in the guarantee. In standard buffered streaming, the API validates each parameter value before sending it back. In the unbuffered mode the fragments go out unchecked, and the joined string can turn out to be invalid JSON. That unbuffered mode is fine-grained tool streaming, enabled per user-defined tool with `eager_input_streaming` set to `true`.